IAM roles in Google Cloud decide who has access when Claude Managed Agents (beta) runs on Claude Models on Google Cloud (Anthropic managed). The reach of such a role is the whole Google Cloud project in which it is granted. If that project holds three workspaces, the role applies to all three of them. Before granting a role, check which workspaces the project contains, since each one falls within the grant.